# The Work Items of the MCP Governance Working Group

The Governance Working Group (WG) of the Model Context Protocol (MCP) refines, documents and stewards the project's governance processes and community values. Its charter lists six active work items. Each one has a status, a target date and a champion.

Two items have a named champion, and in both cases it is Sarah Novotny, the group's interim Lead. The first is the decision-recording convention, titled "Decision-recording convention: what is decided, who ratifies, where". It is in Planning and is due on 2027-01-31, the earliest date on the list. The second is making the community values doc public under `docs/community/`, targeted for 2027-02-28. It is the only item marked In progress.

The other four items are all in Planning, and their champions are still to be determined.

| Work item | Status | Target date | Champion |
| - | - | - | - |
| Decision-recording convention | Planning | 2027-01-31 | Sarah Novotny |
| Community values doc public under `docs/community/` | In progress | 2027-02-28 | Sarah Novotny |
| Code of Conduct reporting and handling path formalised | Planning | 2027-03-31 | TBD |
| Onboarding & mentorship culture doc | Planning | 2027-04-30 | TBD |
| "State of MCP Community" cadence + first published post | Planning | 2027-05-31 | TBD |
| "Ways to contribute beyond code" page | Planning | 2027-05-31 | TBD |

The targets fall at the end of each month from January to May 2027. January through April carry one item each. May carries two, because the "State of MCP Community" cadence with its first post and the "Ways to contribute beyond code" page share the date 2027-05-31.